While reviewing a teammate's pull request, Hannah noticed something uneven in their inventory-audit agent. The request asking Claude to condense the conversation carried a beta header, but the ordinary requests after it did not. The teammate assumed the header was needed just once.

The agent uses server-side compaction, a beta feature of the Claude API that replaces older messages with a summary Claude writes. The beta header `compact-2026-09-04` turns it on. The summary arrives as a compaction block, and the agent puts that block in its history in place of the old messages. Every later request carries the block, so every later request needs the header too.

Hannah's review comment was short: in Python, pass `betas=["compact-2026-09-04"]` to `client.beta.messages.create` on the summary request and on each request that follows it.